A help desk lead at a furniture retailer keeps getting tickets about add-ons in Claude Code that nobody remembers installing on the machine. In each case the engineer had turned the plugin on for their claude.ai account, and Claude Code downloaded and loaded it.

The switch for this is `syncClaudeAiPlugins`, a key in Claude Code managed settings, which the platform or IT admin owns. Setting it to `false` stops Claude Code from downloading and loading the plugins enabled for an engineer's claude.ai account:

```json
{
  "syncClaudeAiPlugins": false
}
```

This key handles the account route. It is one of four that control where skills, agents and plugins come from, and the other three are `strictKnownMarketplaces`, `disableSideloadFlags` and `strictPluginOnlyCustomization`.